**Q: Claude Tag's permission checker keeps stopping an action we're perfectly fine with. Is there some way to approve it ahead of time, ideally without learning a policy language?**

Auto mode allow rules do this. They're written as plain sentences, and they pre-approve actions that the permission checker in Claude Tag (Claude in your Slack channels, on Team and Enterprise plans) would otherwise flag or stop. You'll find them on the Advanced tab of a scope's page in the admin console, where a scope is the organization-wide Slack page, a workspace or a channel. Be careful about breadth, because the rules inherit downward: a rule on a workspace also reaches the channels beneath it. Keep each rule narrow for that reason.